**Q: If my users double-click the .mcpb, it installs silently with no prompts, right?**

No. Double-clicking an MCP Bundle (`.mcpb`), the packaged form of a local MCP server, opens an installation UI in Claude Desktop. In that UI the user reviews the extension's details and permissions, configures any required settings, grants permissions, and completes the installation.

The other two install methods behave the same way. Dragging the file into the Claude Desktop window brings up this installation UI, and so does choosing the file through **Settings > Extensions > Advanced settings > Install Extension…**. None of the three methods skips the review and permission steps.